An engineering team connected its issue tracker to a release-notes agent through an MCP server so that the agent could read closed issues. A month later the server's maintainers shipped a tool that deletes issues, and the agent had it without anyone on the team choosing that.

In Claude Managed Agents (beta), an MCP toolset enables every tool its server exposes by default. The remedy is to reverse the default: set `default_config.enabled` to `false` on the MCP toolset, then enable by name the tools the agent uses. Anything the server adds afterward stays off. The field is `defaultConfig.enabled` in Java and PHP, and `DefaultConfig.Enabled` in C# and Go.

For the release-notes agent, that means naming only the tools that read issues. The team should also look through the agent's other MCP servers and remove any that the agent does not use.